Business requirements change over time, and Anthropic ties success with AI agents to how an organization responds. An organization able to iterate quickly between simple agent approaches and complex ones as those requirements evolve is, by Anthropic's account, the one that can win. The statement is made in the final chapter of the guide "Building effective AI agents."